# Claude Science: From Standalone App to Part of Claude

The name Claude Science has belonged to two different Anthropic products, and only one of them is still available.

The earlier product was the Claude Science desktop app. It was separate software, distinct from Claude itself, and it ran on a researcher's own computer or on a Linux server. The Linux server version, started with the `claude-science` command, counts as part of this desktop app even though it ran on a server. A lab that installed Claude Science on a Linux machine and a scientist who downloaded it to a laptop were therefore using the same product.

That standalone app has closed. Access ended on two dates:

- December 16, 2026, in general
- January 8, 2027, for Enterprise

The current product is also called Claude Science, but it lives inside Claude. Instead of downloading a separate Claude Science program, a person turns Claude Science on in Claude. Once it is on, it adds tools for scientific research to that person's chats, and those chats can take place in Claude on web, desktop, and mobile.

The change affects how a newcomer should be pointed to the product. A graduate student who asks where to download the Claude Science app, or which command installs it on Linux, is describing the closed product. The useful answer is that Claude Science has moved into Claude and is turned on there, after which the research tools are used in a Claude chat.